**How to require verified devices for Remote Control in Claude Code**

Remote Control is how members view or steer local Claude Code sessions remotely. Since Anthropic's announcement on June 25, 2026, Team and Enterprise admins have been able to make a verified device a condition of using it. The feature is called Trusted Devices, and it was released in beta.

**Before you start**

Confirm that the organization is on a Team or Enterprise plan, the two account types the feature was announced for. The person who changes the setting is an Owner of the organization.

**Steps for the Owner**

1. Open Organization settings.
2. Go to Capabilities.
3. Find Remote sessions.
4. Turn on "Require trusted devices".

**What members need to check**

Two names matter once the organization requires trusted devices: `DISABLE_TELEMETRY` and `DO_NOT_TRACK`. A member who has either one set will need to unset it in order to use Remote Control. Having just one of the two set is enough for this condition to apply, so a member should check for both.

The work is split between two roles. The Owner switches on the requirement under Organization settings > Capabilities > Remote sessions, while unsetting `DISABLE_TELEMETRY` or `DO_NOT_TRACK` falls to each member who has one of them set and wants to use Remote Control.